Before planning an agent that streams events while the SDK executes tools for you, check the language. That combination comes from the streaming mode of Claude's beta tool runner, and two SDKs lack it. A team working in PHP can use the runner to automate tool calls but currently gets no streaming from it. A team working in Rust has no runner to start from and writes the manual loop, passing tool results back to Claude in its own code.